**Design note: encryption in the MCP Inspector's file secret store**

On machines without an OS keychain, the MCP Inspector (v2) keeps credentials in a `secrets.json` file and encrypts it when you supply a key.

**Cipher.** The file is encrypted with AES-256-GCM. The key is stretched with scrypt, a key-derivation function, against a random salt generated for each write.

**Goal.** The design covers one threat: the file escaping by itself in a backup, snapshot, copy or commit. That protection requires a high-entropy key that did not leak along with the file.

**Non-goals.** Encryption does not stop code running as the same user, or anyone able to read the key. Root on the host and members of the `docker` group can read the file, the key, or the process memory that holds decrypted values.

**Key strength.** Because the key is derived on every save, the scrypt cost is kept low. A person holding the file can therefore guess a weak passphrase offline, quickly.

**Key location.** Two variables supply the key, and they expose it differently:

- `MCP_INSPECTOR_SECRET_KEY` places it in the Inspector's environment. The same user or root can read it at `/proc/<pid>/environ`, `docker inspect` and `docker exec` reveal it for a container, and it also lives wherever it was saved for launching: a shell profile, an `.env` file, a Compose file.
- `MCP_INSPECTOR_SECRET_KEY_FILE` limits exposure to readers of the key file. The Inspector must read that file, so its own user can too.

**Key loss.** A changed or lost passphrase makes the existing file undecryptable. The Inspector then treats it as empty and refuses to overwrite it, which leaves two remedies: restore the passphrase, or delete the file and re-enter the values.